Every month, a business unit's finance lead writes up why results missed or beat the plan, and the write-ups keep drifting in style. Alice Fong described in May 2026 how she handles this at Anthropic. The monthly financial review is a Google Doc with one tab per month, structured as a variance analysis, meaning actual results compared against forecast. To write up a month, she drops the relevant table from the financial model into the doc, links the supporting context, and asks Claude Cowork for a first pass in the team's existing voice: "revenue was A versus B, off by C%, driven by D." She edits from there. Fong says a consistent voice matters as much as the numbers, and that Claude achieves it when she references the prior month's document.